Every time Priya asks Claude for a client report or slide deck, she pastes in the same colors, fonts and logo rules. A custom skill, a folder of reusable instructions built around a skill.md file, holds them permanently. Anthropic's sample "Brand Guidelines" skill gives her a layout to copy. It opens with metadata:

```
name: Brand Guidelines
description: Apply Acme Corp brand guidelines to all presentations and documents
```

The Markdown body follows in six sections: Overview, Brand Colors, Typography, Logo Usage, When to Apply and Resources. When to Apply lists the covered outputs: PowerPoint presentations, Word documents for external sharing, marketing materials and reports for clients. Resources points to a resources folder with logo files and font downloads. Priya swaps in her agency's values. Skills are available on Free, Pro, Max, Ultra, Team and Enterprise plans and require code execution to be enabled.